**Q: Per-session cost for Claude Managed Agents. Possible via API?**

It is, through the beta Get Cost By Dimension endpoint (`GET /v1/organizations/analytics/cost`, header `anthropic-beta: analytics-usage-cost-2026-08-24`). Three `group_by[]` dimensions describe a Managed Agents session:

- `session_id`: the session that incurred the usage.
- `environment_id`: the environment that session ran in.
- `deployment_id`: the deployment that started the session.

A field appears with a value in a row's `group` object only when you list it in `group_by[]`, for example `group_by[]=session_id`. All three are null for usage outside a managed session. `deployment_id` has one more null case, sessions that no deployment started, so a null deployment row can still hold Managed Agents cost.